Anthropic-managed storage can still receive data from a Claude Platform workspace that was just pointed at a company's own bucket. The data concerned is Sealed Safety Data, and the possibility lasts until the bucket change is in effect. For an Enterprise Frontier Safeguards (EFS) workspace, the required order is therefore to confirm the change first and route customers' real traffic to the workspace afterward.